Combining Anthropic's ready-made document expertise with workflows your organization wrote itself takes one list in Claude Managed Agents, currently in beta. Both kinds of skill, pre-built and custom, are attached at the level of the agent definition, at the moment the agent is created. The list is the `skills` array, and the method that receives it is `client.beta.agents.create`. In Python:

```python
agent = client.beta.agents.create(
    name="Deck Agent",
    model="claude-opus-5-6",
    system="You prepare slide decks.",
    skills=[
        {"type": "anthropic", "skill_id": "pptx"},
        {"type": "custom", "skill_id": "skill_abc123"},
    ]
)
```